**Chunking code and unpredictable files**

Source code, technical content and documents of unknown format all point to the same choice when splitting text for Retrieval Augmented Generation (RAG) with Claude on Google Cloud's Vertex AI. Dividing by character count is the most reliable method for code and technical material, and it is also the safest option when nobody can say which formats will arrive. The name of this strategy is character-based chunking.